An operations director asked for the plant's business system to be linked up, and now that the link works she wants to know what she actually got. A note reading "NetSuite data" would tell her very little.

Claude for Manufacturing's custom-connector skill has Claude register a working connector concretely, not as a general capability claim. Four things go on record:

- What it reaches, as specific entities and fields.
- What it cannot do.
- How it refreshes.
- Which skills it now unblocks.

The skill uses "NetSuite data" as its example of a label that is too vague for the first item. The last item lists skills by name so that the person who requested the connector, here the director, can see the actual payoff.